With or without an SDK, there is a way to call Claude Managed Agents on Amazon Bedrock (beta). The route without one is REST: AWS's guide to Claude Managed Agents links to the REST API reference. The SDK route needs the latest version, obtained by a fresh install or by a package manager upgrade, and the client is found in the same packages that serve Claude in Amazon Bedrock.